**"Keep the skill lean"**

"Keep the skill lean" is a guideline for revising an Agent Skill after evals: fewer, better instructions often outperform exhaustive rules. When execution transcripts (full logs of what the model did in a run) show wasted work, such as unnecessary validation or unneeded intermediate outputs, remove the instructions that cause it. If pass rates plateau despite adding more rules, the skill may be over-constrained. Try removing instructions and see whether the results hold or improve.